New unresolved Sentry issues can be picked up hourly without Sentry having to deliver a webhook. The method is to run `search_issues` once an hour from a Managed Agents scheduled deployment. The Sentry autofix quickstart, found at `managed-agents/sentry-autofix` in anthropics/claude-quickstarts, suggests this as an optional replacement for its webhook trigger, to be offered only once the base loop of reading an issue, fixing it and opening a pull request is working.